Wei is a backend developer at a travel agency who already has a credential at hand from another project. He reuses it for his first call to the beta Claude Tag API and is refused with HTTP 403. He wonders what kind of credential the API expects.

The error code spells it out: `organization_level_scoped_api_key_required`. The API returns this when the credential is not a scoped API key that is bound at the organization level. Both properties count. The credential has to be an API key with scopes, and it has to be bound to the organization level. The details, typed `BetaOrganizationLevelScopedAPIKeyRequiredErrorDetails`, add nothing further:

```json
{"error_code": "organization_level_scoped_api_key_required"}
```

Wei obtains a key of that kind and checks its scopes as well, because Claude Tag needs `read:claude_tag` for a read and `write:claude_tag` for a change.